**Three kinds of waiting in a self-hosted work queue**

A worker for a self-hosted Claude Managed Agents environment (beta on the Claude API and Claude Platform on AWS, header `managed-agents-2026-04-01`) gets its sessions by claiming work items from a queue. The work poller in the Python, TypeScript and Go SDKs does the polling, and three of its options concern waiting. They are easy to confuse because each governs a different wait.

The first wait is inside a single poll. `block_ms` (TypeScript: `blockMs`; Go: `BlockMs`) sets how many milliseconds one poll holds on for work before it returns. The permitted values run from 1 to 999, and the default is the top of that range, so no poll lasts a full second. When a poll returns, the helper issues the next one without any code from you. A null value removes this wait and gives a non-blocking check: `None` in Python, `null` in TypeScript, `param.Null[int64]()` in Go.

The second wait spans polls and begins when the queue has nothing left. `drain` (Go: `Drain`) chooses between stopping at that point and continuing to wait for new work. Shortening or lengthening `block_ms` does not make this choice.

The third wait belongs to a work item rather than to the poller. An item can be claimed and then never acknowledged. `reclaim_older_than_ms` (TypeScript: `reclaimOlderThanMs`; Go: `ReclaimOlderThanMs`) gives the number of milliseconds within which the acknowledgment must arrive, and the poller reclaims items that miss it. A value of 30000, for example, targets items left unacknowledged for 30 seconds.